Long-term Amazon Bedrock bearer tokens are recommended by AWS only for exploration. Such a token, also called an Amazon Bedrock API key, lets you call Claude in Amazon Bedrock (`bedrock-mantle`) without signing requests. It belongs to an IAM user and carries that user's permissions. It remains valid until its expiration date, and a token that has no expiration date never expires.